When an Anthropic Python SDK client should trace through one particular OpenTelemetry provider and also record content on its spans, both choices go in at construction. The provider object is passed as `tracer_provider` at the top level of the `open_telemetry` dict. Content recording is the value `"content"` for `content_mode`, which belongs in a nested dict under `traces`.

```python
from anthropic import Anthropic
from opentelemetry.sdk.trace import TracerProvider
from opentelemetry.sdk.trace.export import ConsoleSpanExporter, SimpleSpanProcessor

provider = TracerProvider()
provider.add_span_processor(SimpleSpanProcessor(ConsoleSpanExporter()))

client = Anthropic(
    open_telemetry={
        "tracer_provider": provider,
        "traces": {"content_mode": "content"},
    }
)
```